List parameters in the Claude Enterprise Spend Limits API are serialized with square brackets after the name. Each value gets its own copy of the parameter, written as the name followed by `[]`. Two user IDs therefore produce two `user_ids[]` entries in the query string:

```text
user_ids[]=user_01AbCdEfGh&user_ids[]=user_01JkLmNoPq
```

The parameter name and its brackets repeat once per value supplied.